Luis deployed Claude Sonnet 5 as `claude-sonnet-5` in Microsoft Foundry an hour ago, yet the recruiters he supports don't see it among their choices when writing to candidates.

On Foundry direct, the path where the Claude add-in calls a Foundry resource directly, the add-in checks which models are deployed only when it connects. Picking up a new deployment in Claude for Outlook takes a new sign-in, and logging out deletes the user's saved Outlook conversations, their writing style, and what Claude has learned about their writing.

Luis avoids a blanket log-out. He asks each recruiter to send a message first, choosing another model if the model menu is there. Those whose message works and who don't need the menu can skip the step. Everyone else hears what will be deleted, and then logs out and signs in again.